Every few days a developer hits the spending cap on the company's Claude apps gateway, sees an error, and messages whoever they guess is responsible. Jonas, who staffs the internal help desk, forwards each of them the same link.

He can have the error carry the link. A developer blocked by a spend limit receives a `429 billing_error`, and the gateway appends the text of `blocked_message`, a field in the `admin` block of `gateway.yaml`, to that error verbatim.

```yaml
admin:
  blocked_message: request an increase at https://go.example.com/claude-limits
```

Because the text is added exactly as written, it should be the whole instruction, including where to go, such as a URL or a Slack channel. The field is optional. While it is unset, the gateway sends only its default message, which is why Jonas's developers had no pointer to follow.